A `user.define_outcome` event in Claude Managed Agents states a deliverable and how to grade it. The Python SDK sends it through `client.beta.sessions.events.send`. The `description` says what to produce, `rubric` is an object of type `text` whose `content` is a string of criteria, and `max_iterations` limits the iterations. Here `STARTER_RUBRIC` is a Python string variable holding the rubric text.

```python
client.beta.sessions.events.send(
    session_id=session.id,
    events=[
        {
            "type": "user.define_outcome",
            "description": "Write a competitor-pricing report as report.md",
            "rubric": {"type": "text", "content": STARTER_RUBRIC},
            "max_iterations": 5,
        }
    ],
)
```